An advisor tool definition that includes `max_tokens` changes the prompt that the advisor model receives. In this Claude API beta feature, the server emits a remaining-tokens budget block in the advisor's prompt, so that the advisor self-shapes its output toward the cap. The cap applies per call to thinking and text combined.

```json
{
  "type": "advisor_20260301",
  "name": "advisor",
  "model": "claude-opus-4-8",
  "max_tokens": 3000
}
```